Image cropping, offered to Claude Fable 5.1 as a tool, takes a chosen region of an image and sends it back cropped and enlarged. Two effects follow. The model can examine specific details, such as a tightly packed corner of a dense chart, in more depth. The tool also scales test-time compute, the computation spent while answering, with image tokens.